`error_code` and `error_message` are the fields that describe a tool search that failed while running in the Claude API. They arrive in the body of a 200 response, inside the `content` of a `tool_search_tool_result` block. A malformed regex produces this:

```json
{
  "type": "tool_search_tool_result",
  "tool_use_id": "srvtoolu_01ABC123",
  "content": {
    "type": "tool_search_tool_result_error",
    "error_code": "invalid_tool_input",
    "error_message": "Invalid regular expression pattern: missing ) at position 1"
  }
}
```

Because the status is 200 here, the status alone can't confirm that the search worked.